**Q: What did Anthropic's Japan leadership say about the Claude reseller program?**

Hidetoshi Tojo, Anthropic's Executive Officer and Head of Japan, commented on the launch of the reseller program for the Claude Partner Network. "Companies in Japan have long grown alongside local partners they trust," he said. He continued: "With this reseller program, our partners can bring Claude to customers in their own language and currency, through the contracts they already have." Tojo added that Anthropic looked forward to working with those partners to help more organizations in Japan put Claude to work safely. Japan and Korea were the program's two launch countries.